**Code review: a raw HTTP caller for Claude Models on Google Cloud (Anthropic managed)**

A Python service was being moved to the Anthropic-operated Claude API that is reached through a Google Cloud project. The pull request built its own headers:

```python
headers = {
    "x-api-key": api_key,
    "anthropic-workspace-id": workspace_id,
}
```

**Comment 1: both headers must go.** Raw HTTP requests to this platform send neither `x-api-key` nor `anthropic-workspace-id`. The workspace ID is part of the URL already, and authentication is a Google access token in `Authorization: Bearer <Google access token>`. The credential header should be:

```python
headers = {"Authorization": f"Bearer {google_access_token}"}
```

If the service stays on raw HTTP, copy the URL from Anthropic's docs page for this platform.

**Comment 2: consider the SDK.** The Python client, currently in beta, gets the token from Application Default Credentials and derives the endpoint from the project ID, workspace ID and location. Once the service uses the SDK, no endpoint string should be written by hand.

```python
from anthropic import AnthropicGoogleCloud

client = AnthropicGoogleCloud(project=project, workspace_id=workspace_id)
```

**Comment 3: arguments beat the environment.** Values given to the constructor override environment variables, so the call above ignores a different `ANTHROPIC_GOOGLE_CLOUD_PROJECT`. Ruby shares Python's names, `project` and `workspace_id`. TypeScript and PHP spell them `project` and `workspaceId`, and Go uses `Project` and `WorkspaceID`.

**Comment 4: no location setting is needed.** `ANTHROPIC_GOOGLE_CLOUD_LOCATION` defaults to `global`, and the deployment should keep that value.